Holding a Zero Data Retention (ZDR) arrangement on Claude Platform on AWS changes the path to one Claude Console setting. Such a customer creates a separate organization in a different AWS account and secures an active private offer for it as well. Having the setting on some other Anthropic organization doesn't help, since nothing transfers between organizations, and once enabled it covers the organization as a whole. The setting is HIPAA readiness.